**When to use `query()` in the Claude Agent SDK**

`query()` in the Python Claude Agent SDK is stateless: each use creates an independent session that does not build on earlier ones. It suits three situations in research work. The first is an independent research question, the second is parallel processing of unrelated tasks, and the third is any scenario that requires fresh context each time. The stateful alternative, for work that needs conversation memory, is `ClaudeSDKClient`.